**We're rebranding one of our company plugins. If a teammate could rename her personal one, surely ours can get a new `name` too?**

The two cases behave differently in the Claude Enterprise Plugins API. An organization-owned plugin, whose `owner` is `{"type": "organization"}`, has a fixed `name`. Your teammate's plugin lives in her personal marketplace, with `owner` set to `{"type": "user", "user_id": "user_..."}`, and its `name` changes when she renames it in claude.ai.

The separate `display_name` field reports the `displayName` that the served version declares.

A `name` is also unique only inside its marketplace, identified by `marketplace_id` (prefixed `marketplace_`). Another marketplace in the same organization can hold a plugin with the same `name`.